`@client.onTranscriptData`, `@client.onJoinConfirm` and `@client.onLeave` are decorators that attach callbacks to an `rtms.Client()` in the Zoom RTMS Python SDK. As shown in the partner-built Zoom plugin's RTMS SDK quickstart (anthropics/knowledge-work-plugins), the Python transcript callback has four parameters, `(data, size, timestamp, metadata)`, and turns the data into text with `data.decode('utf-8')`. The JavaScript `@zoom/rtms` equivalent has three, `(data, timestamp, metadata)`, with no `size`.

```python
client = rtms.Client()

@client.onTranscriptData
def on_transcript(data, size, timestamp, metadata):
    text = data.decode('utf-8')
    print(f'[{metadata.userName}]: {text}')

@client.onJoinConfirm
def on_join(reason):
    print(f'Joined: {reason}')

@client.onLeave
def on_leave(reason):
    print(f'Left: {reason}')
```